**A signing key listed in the published fingerprints table isn't in the key set I got back for our Access Transparency log. Skip it and continue?**

If that key is required, reject the newly fetched checkpoint. Required keys are determined by the Published key fingerprints table's signing dates and the algorithms you support (ML-DSA-65 is left out before February 12, 2027), whatever the key set contains.

With the transparency log (in beta, read through the Compliance API), a fresh checkpoint, the signed commitment to all entries so far, is rejected in three cases:

- A required key is missing from the key set.
- A required key has no signature line, or its signature does not verify.
- No key is required at all, for example because you support none of the algorithms.